**How to build a Zoom Video SDK app for iOS, following the Zoom plugin's skill**

The partner-built Zoom plugin for Claude includes an iOS Video SDK skill that sets out a primary implementation path in five steps.

1. Have the backend generate a short-lived Video SDK token.
2. In the app, initialize the Video SDK and register delegates, which are the objects that receive the SDK's events.
3. Join the session from the app with a user identity plus the token.
4. Map the participant and media events that arrive through the delegates to UI state.
5. Handle leave or disconnect with explicit cleanup.

Two notes in the skill shape how these steps are carried out. The first concerns credentials: keep the SDK key and secret on the backend only. Step 1 therefore happens on the backend, and what the iOS app uses in step 3 is the short-lived token rather than the key or the secret.

The second note concerns state. The skill says to prefer a deterministic session state machine to avoid UI desync, the condition in which the interface no longer matches the actual session. A state machine tracks the session as a defined set of states and transitions, and a deterministic one reaches the same next state whenever it has the same current state and event. That recommendation bears most directly on step 4, where delegate events become UI state, and on step 5, where the session ends either because the user leaves or because of a disconnect.